A Content Security Policy error in the browser console for one origin, while an MCP App's other declared origins keep working in Claude, can come from an unreadable entry. Claude discards an entry that it can't read in `connectDomains` or `resourceDomains` and enforces the rest of the list, so requests to the discarded origin fail. One thing to check is the scheme: every origin in `_meta.ui.csp` should start with one, as `https://api.example.com` does, or with `wss://`.